**Q: So my reporting job on the Claude API had been humming along, and then the beta Organization API sent back `too_many_report_groups`. What went wrong, and what do I do now?**

At least one day in the report has usage in more groups than the report is able to return. That is the condition behind `too_many_report_groups`, an error with HTTP status 400.

The error message names the endpoint to use instead, so read it and send your request there. This differs from `report_page_too_large`, another 400 error in the beta Organization API, which concerns a page holding too much usage and is fixed by a lower `limit`. The details type for the groups error is `BetaTooManyReportGroupsErrorDetails`.